Jonas has written to an angry customer: "The system caused a processing irregularity." His message opens with a fix and ends without saying what happens next. A colleague says it reads badly, and he wants to know why.

The principles in the /draft-response skill of Anthropic's customer-support plugin (anthropics/knowledge-work-plugins) explain each fault. A response should acknowledge the customer's situation before jumping to solutions. It should never overpromise, never mislead and never hide bad news in jargon. When appropriate it should take responsibility, saying "we" rather than "the system" or "the process". Every response should have a clear next step or call to action. The skill also says to match the customer's energy: be empathetic first with a frustrated customer and enthusiastic with an excited one. Jonas's customer is frustrated, so the rewrite begins with empathy.